**The Notion plugin for Claude Code**

The Notion plugin is listed in the Claude marketplace on claude.com. It is a Claude Code plugin made of two parts packaged together: Notion Skills and the Notion MCP server. Its listing describes it as "Notion Skills + Notion MCP server packaged as a Claude Code plugin." Once installed, the plugin brings a team's Notion workspace directly into Claude Code.